Suppose an administrator wants to see whether the company's own bucket for the Enterprise Frontier Safeguards beta is **Active**, **Draining**, or in some other state. The steps are to open the Claude Console, go to Data retention (platform.claude.com/data-controls/retention), and select **Organization** at the top. Every customer-owned bucket then has its status listed under **Storage destinations**.